The API team at Tomasz's company owns `packages/api/` and changes its conventions every few weeks. Each time, Tomasz has to edit one shared instruction file at the top of the monorepo, and the notes drift away from the code they describe.

Claude Code handles this with a per-directory `CLAUDE.md`, an instruction file stored inside the directory alongside its code. It is the right choice when directory owners maintain their own conventions and the instructions should be versioned with the code. Tomasz creates `packages/api/CLAUDE.md`, for example:

```markdown
Write database queries with the Knex query builder. Never put raw SQL strings in route handlers.
Never edit a migration after it has merged. Add a new migration instead.
```

When someone starts Claude from `packages/api/`, the file loads at launch. When Claude is started elsewhere, such as the repository root, it loads on demand instead.